**Our cluster's Agent Sandbox CRDs show only `v1beta1`. Can I cross the sandbox migration off the list for self-hosted Claude Managed Agents on GKE?**

Not yet, because the cluster is only one of two places to look. GKE's automatic upgrades replace the Agent Sandbox add-on's `v1alpha1` API with `v1beta1`, and your sandboxes have to move along with it. You need to migrate if either of these still shows `v1alpha1`:

- The stored versions of the cluster's Agent Sandbox CRDs: `sandboxes`, `sandboxclaims`, `sandboxtemplates` and `sandboxwarmpools`.
- Any install of the `cma-sandboxes` Helm chart, judged by the API version of the `SandboxTemplate` object in its Helm manifest.

A single environment whose chart install still uses `v1alpha1` is enough to require the migration, even when the CRDs look clean. How you migrate then depends on the cluster's GKE version.